**Showing archived sessions in the earlier Claude Desktop layout**

If your Claude Desktop Code tab has the earlier layout and you want to see sessions you archived, pick **Status** followed by **Archived**. To reorder or cluster the sidebar's session list, use **Sort by** or **Group by**. All of these choices come from one icon in the session list, which shows without your having to hover over anything: the **Filter** icon.